Overnight, a radio station's playlist-blurb tool produced a garbled result from one Claude call. The on-call developer starts drafting a report to Anthropic with a screenshot and a rough time of day, which says little about which call went wrong.

A report about a failed Claude API call should carry the request ID. The API sends that identifier in the `request-id` response header, and the Anthropic Python SDK copies it into `_request_id` on every response object. The tool can record it beside each blurb, so the ID is on file when a failure has to be reported.

```python
message = client.messages.create(
    model="claude-opus-5-6",
    max_tokens=1024,
    messages=[{"role": "user", "content": "Introduce tonight's jazz hour."}],
)
print(message._request_id)
```

The logged value goes into the report to Anthropic.